Not every option on Claude Platform lowers a bill, and Anthropic's figures show three that do not. Speed of up to 2.5x more output tokens per second, at unchanged quality, costs double the standard token prices; that is fast mode. Roughly 2.1 times the single-model cost on a coding benchmark is the figure for adding an advisor model. Up to 57 points more tasks solved on one coding benchmark, none more on another, and no increase in cost per solved task describe setting the output cap, `max_tokens`, to 64,000.